**Q: After I pressed Esc, my Claude Code mod could still message one subagent, but messages to another subagent and to a teammate bounced. What decides that?**

For subagents, it depends on whether they're still running. A running subagent receives the `$.session.send` message. One that has finished isn't resumed, and the call resolves with:

```javascript
{ isDelivered: false, reason: 'Agent "<id>" was not resumed: <reason>.' }
```

Here `<id>` is the subagent's id. A refused send to an agent team teammate resolves with a different message, where `<name>` is the teammate's name:

```javascript
{ isDelivered: false, reason: 'Teammate "<name>" was not messaged: <reason>.' }
```

Following an interruption, `<reason>` is `the session was stopped and nobody has sent input since`, and refusals continue until the user's next input. This handling needs Claude Code v2.1.304 or later.